# Worked example: giving developers Claude Code in Claude for Government

An organization owner at an agency hears from a developer who writes code in Claude Desktop every day but cannot use Claude Code from a terminal. The owner opens **Product availability** on the admin portal's **Config** page and finds that two separate settings are involved.

**Code in Claude Desktop** is on by default. It lets members use Claude Code inside Claude Desktop to write and run code, which explains why the desktop side works. **Claude Desktop** itself is also on by default. The setting named **Claude Code** governs the command-line tool, and it is off by default, as is **Claude for Microsoft 365**, the add-in for Excel, Word, and PowerPoint. While any of these three application settings is off, the members it applies to cannot use that application.

In this agency, the tenant has turned **Claude Code** off. An organization cannot turn on a product in that state, so the owner asks the tenant administrator to change it.

A colleague proposes turning off **Code in Claude Desktop** once the terminal tool is available. The owner declines, because members without it cannot continue their existing Code sessions.

The developer also wants to use `/loop`. That depends on **Scheduled tasks**, which is on by default and lets members set up tasks that Claude runs on a schedule. It applies to Claude Desktop 2.110.0 or later and to Claude Code. Turning it off would also disable scheduling in Claude Code, `/loop` included, so the owner leaves it on.